Caylent, an AWS cloud consultancy, faced a scoping bottleneck before it built Caylent Accelerate, its agentic delivery system based on Claude. Its cloud migration assessments had to map application and server dependencies, and for a mid-sized environment that took months of analysis before a single server moved. The Caylent team described the effect this way: "Human bandwidth set a hard ceiling on how many engagements we could accurately scope."